Developers used to Claude's web search tool, which always has citations on, may expect the same from web fetch. Web fetch starts with them off, and they are an opt-in feature. To let Claude point to the exact passages of a fetched document, the tool definition in a Messages API request needs the `citations` parameter switched on, for example `{"type": "web_fetch_20250910", "name": "web_fetch", "citations": {"enabled": true}}`.